A fourth-grade teacher has a short story picked out for tomorrow but no idea how to order the period. Anthropic's `k12-lesson-plan-creation` skill, in the `anthropics/k12-teacher-skills` repository, treats grade band as the primary structural branch when it builds an English language arts (ELA) lesson. Its ELA reference file, `references/ela.md`, places grades 3–5 in a band called "Transitional Comprehension" and gives a typical arc of six phases: Launch → Close Reading → Discussion → Vocabulary → Writing Task → Exit Ticket.

For her story, that means opening with one focused prompt, reading the text twice, discussing it, studying two words, writing from evidence, and closing on one text-dependent question. The arc is typical rather than fixed, and the file says to scale it to the teacher's request.